**Q: Late in long runs, my Claude Sonnet 5.6 agent quotes figures that don't match what its tools returned. We have `clear_tool_uses_20250919` on. Related?**

It could be. `clear_tool_uses_20250919` is part of context editing and clears old tool results from the conversation. Claude Sonnet 5.6 can make up values that were cleared, and so can Claude Sonnet 5.5.

One thing differs between them. Claude 5.5 and earlier models get a warning before old tool results are cleared, while Claude Sonnet 5.6 gets none. As a result, Claude Sonnet 5.6 might also fetch the same results again. Check that your agent keeps the results it needs, such as the figures it has to report at the end of the run.